**I've got a design spec as a PDF that I'd like to hand to Claude Code. Should I attach it in the terminal or the desktop app? Also, does @ file completion work the same in both?**

Attach it in the Code tab of Claude Desktop, which takes both images and PDFs as file attachments. In the Claude Code CLI, attachments are images that you paste or drag in.

As for @mentions, typing `@` to reference a file comes with autocomplete in both the CLI and Desktop. Desktop has one exception: the first message of a cloud session gets no autocomplete for file mentions.